The `auto` tool policy in Claude Managed Agents (beta) puts a server-side check on every call, because no person can approve each call over a long run. It has two limits. It is not a human checkpoint, so a call may run without anyone having looked at it. It can also read earlier tool results, and text in one of them can influence its evaluation of a later call. For a tool whose calls a person must review before they run, set `always_ask`, which holds each call for approval.